**Q: My district is moving our Claude accounts into its new organization, and I don't want to lose my work. How do I save a copy?**

Export and download your data from Organization settings > Data and privacy before the deadline of the 30-day migration window. This matters during a Claude for Teachers account migration because not everything can move into the district organization, and an account that does nothing is closed at the deadline and deleted along with its data. If you can't export, contact Support, and do that before the deadline as well.